**A system prompt can do citations just as well, right?**

*It's one line: "quote the document for every claim." Why bother with a dedicated API feature?*

The two aren't equivalent when the citations have to be trustworthy. With the Claude API's built-in citations feature, the API parses each citation into a defined response format and extracts the quoted passage, returned as `cited_text`, directly from your documents. Because of that, every citation is guaranteed to be a valid pointer into the material you provided. There is a quality difference too: in Anthropic's evaluations, the feature was significantly more likely to cite the most relevant quotes than approaches based purely on prompting. To switch, set `"citations": {"enabled": True}` (Python syntax) on each document block in your Messages API request. All active Claude models support it.